**Limiting network access for an agent's environment**

Restricting network access in Claude Managed Agents (beta, `anthropic-beta: managed-agents-2026-04-01`) is done on the environment, in the CreateEnvironment body. The value to send is `limited`, its alternative is `unrestricted`, and either one goes in the `type` key of the union at `config.networking`. It does not go in `config.type`, which has a separate job: stating whether the environment is `cloud` or `self_hosted`.

```json
{
  "name": "test-runner",
  "config": {
    "type": "cloud",
    "networking": { "type": "limited" }
  }
}
```